What changes between creating a presentation with an Agent Skill and asking Claude to extend it? The skill list and the `CodeExecutionTool20260521Param` tool remain as they were. The history gains Claude's reply through `response.ToParam()` plus the user's new instruction. The container settings gain an id that the opening request did not have, which the Anthropic Go SDK stores in the `ID` field of `anthropic.ContainerParams`.

```go
// params is the first request: OfContainers has Skills and no ID
params.Messages = append(params.Messages,
    response.ToParam(),
    anthropic.NewUserMessage(anthropic.NewTextBlock("Add a fourth slide")),
)
if response.Container.ID != "" {
    params.Container.OfContainers.ID = anthropic.String(response.Container.ID)
}
```